Lokalise, a localization platform that uses Claude in its translation engine, changed its view of what AI translation should deliver. CMO Etgar Bonar said, “Our journey with AI started with helping customers get translations faster and more cost-effectively, but we soon realized that quality matters just as much.” The insight led Lokalise to build an AI-driven localization process that bridges the gap between machine and human translation without compromising efficiency.